An infrastructure lead at a growing software company now runs dozens of AI agents across several teams. When one is suspected of compromise, he wants to withdraw its standing, and he wants every service to check who is connecting.

The Enterprise tier of Anthropic's guide "Zero Trust for AI Agents", the level that most organizations with significant deployments should target, covers this under agent identity verification. The capability is certificate-based authentication with full lifecycle management. The guide lists three steps: issue X.509 certificates to each agent, require certificate presentation for all service connections, and implement certificate lifecycle management, including rotation and revocation.

Revocation is the part that answers his first concern, and mandatory presentation answers the second. These steps strengthen the Foundation tier's unique cryptographic identifiers rather than replacing them, since each tier in the guide builds on the one before it.